Subtext is a session replay product built for AI agents instead of humans. It is listed as a connector in the Claude marketplace at claude.com/marketplace/plugins/subtext-connector. After Subtext is connected, Claude agents can open real production sessions and investigate them directly. Nobody has to scrub through a timeline or watch a video, because the agent works on the session itself.